**Q: I assumed a plugin agent could carry its own `mcpServers` and `hooks` in frontmatter, so I added both. Neither does anything. What did I get wrong?**

Claude Code ignores those fields when the agent file belongs to a plugin. Four frontmatter fields are skipped in plugin agents: `permissionMode`, `hooks`, `mcpServers`, and `initialPrompt`. A plugin's agent file has no way to bring in hooks or MCP servers by itself.

Move both up to the plugin level. Hooks, which run something automatically on a lifecycle event, go in `hooks/hooks.json` at the plugin root. MCP servers, which give Claude tools from an external system, go in `.mcp.json` at the plugin root. After adding them, run `/reload-plugins` or start a new session so Claude Code loads them.